**No reasoning text in the stream: is thinking switched off?**

A developer reading a Claude Managed Agents event stream may search the thinking-related events for the reasoning itself, find none, and conclude that thinking is disabled. That conclusion is mistaken. Sessions have extended thinking on by default, and the events related to it report progress without including what was thought. These events are named `agent.thinking`. Their lack of thinking content is the expected behavior, so a log viewer should treat them as progress markers.